The owner of a small online furniture shop does much of her thinking in Claude, but the numbers about her business live in many other places. She wonders whether anything in Claude's catalog of add-ons could bring that data within reach.

The Claude marketplace lists a plugin called Coupler.io. Its tagline states its purpose in one line: "Access business data from hundreds of sources." That matches her problem, which is scattered data. The plugin's page in the marketplace offers an "Add to Claude" link, which opens in a new tab. According to the listing, the plugin works by connecting to the user's Coupler.io data flows, and the business data it covers includes marketing, financial, sales and e-commerce data.